Every day begins the same way for Priya, an independent recruiter: forty minutes of scanning email and calendar to work out what matters, plus a sticky note listing candidates who never replied.

The morning brief in Claude Duet covers that routine. Each morning Claude Duet looks across your email and calendar and picks what most needs your attention. It can also start the first steps, such as drafting replies for you to review. During the day it sends updates on the work it's doing and follows up on threads that have gone quiet, which addresses her sticky note.

It works with apps connected in Claude, such as Gmail and Google Calendar. It checks accounts at set intervals, so something urgent can arrive between checks. Claude Duet is an invitation-only research preview for Pro, Max, and Ultra plans in the US, India, Indonesia, Brazil, and Japan.